**Did Chatbase use its own product for support? If so, what did the team learn?**

It did: Chatbase, the AI customer support platform that uses Claude, acted as its own first customer. According to Anthropic's case study, that experience showed the team that AI could do two jobs. It could handle routine inquiries, and it could also surface valuable insights about customer sentiment and product feedback. Founder Yasser Elsaid put the second job this way: "The AI can summarize exactly what customers want, what parts of the product they dislike, and how their sentiment changes over time."